**Q: As an admin, I believe I can let Claude read Slack while blocking it from sending messages. Is that right, and what else do I control?**

That's right. Anthropic says admins can limit what each connector does, and its own example is Claude being able to read Slack but not send messages on a user's behalf. Whichever way a tool is connected, Claude also works within the user's existing permissions. On Claude Enterprise plans, admins decide who can use which products and connectors, and they set spend limits for the organization at a granular level.